**Q: We have customer-managed encryption keys set up, so I assume they cover everything Claude Code sends, even now that we've moved it behind our LLM gateway. Correct?**

No, there is an exception. When an organization uses customer-managed encryption keys (CMEK) and routes Claude Code through an LLM gateway or a custom `ANTHROPIC_BASE_URL`, CMEK doesn't apply to Claude Code's operational telemetry on those sessions. An LLM gateway here means a service between Claude Code and the cloud provider that handles authentication and routing.

If you want telemetry off for every developer, deliver `DISABLE_TELEMETRY` through managed settings. Running `/status` in Claude Code shows the base URL that a given session is using, which helps you see whether the exception affects it.